**Why the Claude API names one cause when several edits broke reasoning**

A request can carry several changes to earlier history, each able to invalidate `thinking` blocks on a preserved-thinking model such as Claude Haiku 5.5, yet the response identifies just one cause. That cause belongs to the first block that failed, so only the earliest edit is described and the later ones go unnamed. The signal that more edits exist is the kind value `multiple`, which accompanies the cause given in the diagnosis header. Message Batches API items come with no such header while the opt-in field for the check is unset.